**Q: Client ID and audience are already pinned, but we want finer control over which Okta tokens get Claude access. Which side do I configure, Okta or Anthropic?**

Both, in that order. Custom claims are the tool for finer-grained scoping in Workload Identity Federation (WIF).

1. In Okta, open your custom authorization server's **Claims** tab and add the claims to the access token.
2. In the Anthropic federation rule, the resource that determines which tokens are accepted, match those claims within the `match` block.

For the second step you have two mechanisms: the rule's `claims` map, or a `condition` written in Common Expression Language (CEL). Custom claims are optional on the Okta side. Whichever mechanism you pick, keep the `match` block at the narrowest scope that fits your use case.